**Q: Am I right that the Bitly plugin for Claude can only make new short links, with no way to edit or remove them?**

No, the plugin has tools for more than creation. The Bitly plugin in the Claude marketplace includes six tools for working with short links:

- `create_short_link`
- `get_short_link_details`
- `update_short_link`
- `delete_short_link`
- `expand`
- `custom_backhalf`

Editing and removal correspond to `update_short_link` and `delete_short_link`, while `get_short_link_details` is the tool named for looking up a link's details. The remaining two, `expand` and `custom_backhalf`, are the only ones in this group whose names do not contain "short_link".